**How do I cut off Claude's access to Microsoft 365, either for myself or for the whole company?**

Access granted to the Microsoft 365 connector for Claude is revocable at both levels. As a member, you disconnect your own integration in **Customize > Connectors**. To end it for everyone, an Owner on a Team or Enterprise plan removes the connector for the entire organization in **Organization settings > Connectors**. The two routes live in different menus: Customize holds a member's personal connection, and Organization settings holds the organization-wide removal that Team and Enterprise Owners control.